A prefill on Claude Opus 4.5 (`claude-opus-4-5-20251101`) can set the format of a multiple-choice answer. This Python SDK request to the Claude Messages API puts the prefill, an `assistant` message, last:

```python
import anthropic

message = anthropic.Anthropic().messages.create(
    model="claude-opus-4-5-20251101",
    max_tokens=1,
    messages=[
        {
            "role": "user",
            "content": "What is Latin for ant? (A) Apoidea, (B) Rhopalocera, (C) Formicidae",
        },
        {"role": "assistant", "content": "The answer is ("},
    ],
)
print(message)
```

The response text is `C`, and `stop_reason` is `max_tokens` because output ends after one token. Longer answers need a higher `max_tokens`.